Last quarter Rafael's organization was approved for verified cyber access to Claude. The company has now opened an Azure subscription, and he has started gathering material to apply all over again. Meanwhile, a sister company with its own Claude organization has asked whether it can borrow his approval.

The Cyber Verification Program (CVP) answers these two cases differently. Adding a cloud account to an already approved organization needs no new application. Rafael links the Azure subscription to the same Anthropic organization in the Verification Portal, and he also turns on his organization's tier, meaning its CVP access tier, for the new account. The sister company is another matter: each Claude organization needs its own application, so it has to apply separately.